Amara builds website-testing tools, and her Model Context Protocol (MCP) server launches a browser that matters for twenty minutes and then becomes clutter. Giving out IDs seemed right to her for permanent records such as tickets, but she was unsure about something this temporary.

SEP-2567 (Final, created 2026-03-11) says explicit state handles, the IDs that a creation tool returns and later tools accept, also suit less-persistent objects such as a browser context or an in-progress cart. A server adapts the pattern by giving the created object a limited lifetime, by limiting its discoverability to the principal (the caller identity) that created it, or by doing both.

Amara can expose `create_browser()`, return a `browser_id`, and let the browser expire. The server owns the state, the client holds only a name for it, and authorization is checked on every call. Stating the expiry policy in the tool's description makes it visible to the model.